An engineering lead is writing an internal note on a plugin that the marketing team wants to add to Claude. He needs two things for it: the external address the plugin connects to, and a list of what comes bundled with it.

For the AppFollow AI Toolkit plugin in the Claude marketplace, the "What's included" list supplies both. There is one connection, named Appfollow, which connects to `mcp.appfollow.io`. There are also six skills, each a packaged workflow or set of rules:

- `aso-audit` audits one app on the App Store or Google Play, read-only.
- `competitors` finds an app's rivals and builds a competitive audit.
- `feedback-analysis` analyzes app or collection feedback over a time window.
- `keyword-tracking` follows an app's keywords over time.
- `search` finds an app and starts tracking it.
- `using-appfollow` holds the always-loaded rules for the other skills.